A logistics company generates long shipment-audit reports with Claude through Amazon Bedrock. The code calls Converse, and the team wants reports that stop partway to carry on from where they paused.

Resumable Messages, which lets a paused response be resumed with a token, is the matching feature, but the call path matters. On Amazon Bedrock (bedrock-runtime) it works only through InvokeModel, and Converse is not supported, so the team has to move these calls to InvokeModel. Neither Amazon Bedrock offering has the feature in AWS GovCloud.

Should the team change providers, the feature is in beta everywhere it is offered: the Claude API, Amazon Bedrock, Claude Platform on AWS, Microsoft Foundry, and Claude Models on Google Cloud in both the Anthropic managed and Google managed forms.